A volunteer coordinator at a food bank keeps the shift schedule in a Google Doc. He wants the charity's spare domain to lead to it, and the link in his clipboard is a shortened one from an old flyer.

Domain for Anything by WeInc, a plugin for Claude, can point a domain at any https page: a Notion page, Linktree, Shopify store, booking page, Google Doc or anything else. The Google Doc qualifies. The shortened link does not, because the plugin refuses four kinds of destination: shortened links, downloads, non-https addresses and fake sign-in pages. The coordinator should give Claude the document's full https address instead of the short one. For the same reason, a link that downloads the schedule as a file would be refused, and so would an address that lacks https.